**Location of the frontend-design skill on GitHub**

Anthropic's frontend-design skill is published in full on GitHub. The repository is `anthropics/claude-code`, and the path within it is:

```text
plugins/frontend-design/skills/frontend-design/SKILL.md
```

The file is on the `main` branch. It is a companion reference to `<frontend_aesthetics>`, the sample system prompt snippet Anthropic offers to encourage better frontend design from Claude. A blog post on improving frontend design through skills, at https://www.claude.com/blog/improving-frontend-design-through-skills, gives a detailed guide to the topic.